# How to check an IP allowlist update locally before sending it (Python SDK)

Several 400 errors from the Claude Admin API's IP allowlist endpoints can be predicted on your side. The feature is in beta, and the Python SDK sends the `admin-ip-allowlist-2026-10-22` header for you.

```python
import ipaddress
import anthropic

client = anthropic.Anthropic()
wanted = ["198.51.100.0/24", "203.0.113.5/24", "2001:DB8:0:0::/48"]

current = set(client.beta.organization.ip_allowlist.retrieve().ip_ranges)
target = {str(ipaddress.ip_network(r, strict=False)) for r in wanted}
added, removed = target - current, current - target

for r in added:
    net = ipaddress.ip_network(r)
    if net.prefixlen < (8 if net.version == 4 else 32):
        print("too broad:", r)
if len(added) + len(removed) > 450:
    print("split across requests")
if len(target) > 1000 and len(target) > len(current):
    print("list would grow past the limit")
```

**Normalize first.** The API stores `203.0.113.5/24` as `203.0.113.0/24`, `203.0.113.5` as `203.0.113.5/32`, and `2001:DB8:0:0::/48` as `2001:db8::/48`. Comparing raw strings would report differences that aren't real. Building a set also collapses two spellings of one network, which the API rejects with `ip_allowlist_duplicate_range`, naming the network in `ip_range`. Unchanged ranges mean an unchanged `ip_ranges_version`, regardless of whether the allowlist is on.

**Test breadth on additions only.** Nothing wider than `/8` (IPv4) or `/32` (IPv6) can be added, while an over-broad range already on the list can stay. The API answers `ip_allowlist_range_too_broad`, and the range in `ip_range` must be split into narrower ones.

**Count.** One request allows 450 additions plus removals. Growth past 1,000 ranges returns `ip_allowlist_too_many_ranges`, although a list already over that size can stay. A full list has no space for old and replacement ranges together, so drop unused ranges or merge several into a broader one first.

The script does not test for lockout. With the allowlist on, omitting your own address returns `ip_allowlist_would_lock_out` with `current_ip`. Codes arrive in `error.details.error_code`, and helper fields sit beside them in `error.details`.